The august connector's listing in the Claude plugin marketplace suggests prompts to try first, and several of them address an individual digital twin, a model of a person trained on the company's own data. These include "Ask a power user what almost made them cancel last month", "Ask my support lead's twin what is eating their week" and "How would a skeptical new signup describe what we do after five minutes?".